Auto memory in Claude Code was changed in version 2.1.345 so that Claude can again act on a go-ahead that the user asked it to remember. An example is "always push after you commit", which Claude can follow without asking each time. Computer use on macOS changed in the same release: when the user types a new prompt, Claude can again use the apps that the user allowed in the last 24 hours.